# Design note: Claude Approvals policy files in a monorepo

A repository can have a root `.claude/approvals.yml` and subdirectories with policy files of their own. This note records how Claude Approvals behaves when those policies are enforced. A rule *covers* a file if its `paths` match, its `mode` is `enforce`, and it has a `verdict`. It *applies* if it matches, is enforced, and its `if` condition is true or absent.

**Selection happens per changed file.** Approvals chooses the nearest enforcing policy file that covers the file and has an applying rule with a `verdict` key. It uses the applying rules from there, each contributing its own verdict or its first true `override`.

**Repository-wide requirements need `nested: inherit`.** Applying rules from policy files higher up join in when they carry that marker:

```yaml
  - purpose: "A change in a .claude folder takes two people."
    paths: ["**/.claude/**"]
    nested: inherit
    verdict: { claude: comments, seats: 2 }
```

**`nested: bypass` sets other rules aside.** If such a rule has a `verdict` and applies, the `overwrite` rules in its own policy file are bypassed, along with all rules in policy files below it.

**Gaps between team directories have consequences.**

* A changed file that no rule covers gets no requirements from the rules. Approvals can still require one person for a protected file, meaning one that controls how pull requests are reviewed.
* A pull request with no covered file normally gets no check. Where GitHub requires the check on the default branch, it normally ends neutral as **Nothing ran, not blocking: no file is covered**, and GitHub counts that as a pass.
* Moving a file between a covered and an uncovered path makes Claude comment that Approvals did not run. With a required check, merging takes permission to bypass the requirement.